**Saved logins: plans and region at announcement**

Saved logins for Claude's browser tasks, which let Claude's cloud browser sign in to a site using a login the user saved earlier, were in beta when Anthropic announced them on Dec 18, 2026. At that date the feature was rolling out gradually. The plans named in the Claude changelog were Pro, Max, and Ultra, and the region named was the US.